**Q: So is the takeaway basically that the leanest prompt that works reliably is the best one?**

Yes, that is how Anthropic's guide "Best practices for prompt engineering for 2026" concludes. It says the best prompt isn't the longest or the most complex: "It's the one that achieves your goals reliably with the minimum necessary structure." Reliability is part of the standard, so the prompt still has to meet the goal consistently.

The guide advises starting with the core techniques (being specific, being clear and providing context), using them until they become second nature, and layering in advanced techniques only when they solve a specific problem.